The Dynatrace MCP Server, a deprecated Claude marketplace plugin that is no longer maintained, is described as a way to access Dynatrace observability data, but its tool list goes beyond queries. It also includes these five tools:

```
send_slack_message
send_email
send_event
create_dynatrace_notebook
reset_grail_budget
```

Three of the names start with `send_` and cover a Slack message, an email and an event. The remaining two refer to creating a Dynatrace notebook and resetting the Grail budget.